The consolidation pattern for Claude Managed Agents (beta) has three ordered steps, and a client runs them on the first connect as well as on every reconnect:

1. Open the session's Server-Sent Events (SSE) stream.
2. Fetch the session's event history, which covers any period when the client was not connected.
3. Yield the history, then the stream, skipping any `event.id` already delivered.

It exists because the stream does not replay past events. The history and the stream overlap, and the ID check removes the repeats.